**We got a Safety Notice with a `respond_by` date. I assume that's our new deadline for the case? And how do we reply?**

It isn't an extension. In Enterprise Frontier Safeguards (beta), you have 7 calendar days from a Safety Case's `created_at` to respond to it. A Safety Notice is a separate message from Anthropic about your cases or organization. Its `respond_by` says when Anthropic asks for an answer, or is `null`, and it adds nothing to those 7 days.

How you reply depends on the notice's `kind.type`:

- For `response_requested`, write your response file, the JSON file that reports what your investigation found. On Amazon S3 it goes at `review-responses/<case_id>.json`.
- For `question`, contact your Anthropic account team.